**Q: URL mode elicitation can kick off an OAuth flow, so I can use it as the login for my own MCP server, correct?**

No. Under the 2026-07-28 Model Context Protocol (MCP) specification, MCP servers MUST NOT rely on URL mode elicitation to authorize users for themselves. URL mode, which directs a user to an external URL outside the client, does support OAuth, but in a different role: it lets your MCP server act as an OAuth client to third-party resource servers. That external authorization is separate from MCP authorization, the OAuth flow that governs the client's access to your server. The client's bearer token remains unchanged by a URL mode elicitation. URL mode dates from the `2025-11-25` version and may change in future revisions.